**Q: We're reorganizing workspaces. I figured I could point the Anthropic Terraform provider at the new workspace and our agents would come along. Will they?**

A: They won't. Agents, skills, tunnels, and the other resources inside a workspace can't move to another workspace. More broadly, a resource that the provider manages can't move to another platform, organization, cloud account, project, or region. You have two options. The first is to recreate the resource in the new location. The second is to remove the resource with `terraform state rm` and then import one that already exists in the new location.